A 401 answer from a proxy, on Claude Code requests that combine `ANTHROPIC_AUTH_TOKEN` with a custom `ANTHROPIC_BASE_URL`, calls for setting `ANTHROPIC_API_KEY`, `apiKeyHelper` or a custom header. The advice follows from a change in version 2.1.353 of Anthropic's coding tool. After that change, those three are the only things that set `x-api-key` on such requests.